Work that has to repeat can be set up in Claude Desktop with scheduled tasks, or around the Claude Code CLI with cron jobs and CI pipelines. Driving Claude Code from a script is different, because the Desktop Code tab doesn't offer scripting and automation. For that need, turn to the CLI's `--print` flag or to the Agent SDK.